SEP-2133, created 2025-01-21, gives Model Context Protocol (MCP) extensions their own versioning, separate from the core protocol's. The rationale is that an extension is an optional addition to the specification, so nothing requires its version to be tied to the core version. Separate versions also allow more rapid iteration. Extensions SHOULD be versioned under the proposal, but it does not specify the exact versioning approach. SEP-2133 is Final and preserved as a historical record, so the current MCP specification governs where the two differ.